**Decision guide: webhook or schedule for Claude ticket routing?**

Use this guide when you have a script that classifies support tickets with the Claude API and need to pick how tickets reach it. The candidates are push-based integration, where the ticket system calls your routing service with a webhook event, and pull-based integration, where your code fetches tickets on a schedule.

**1. What APIs does your ticketing system provide?**
Answer this first, because the choice depends on it. Check whether the system can send webhook events to an outside service, and whether it lets your code retrieve the latest tickets. An approach that the system's APIs do not support drops off the list.

**2. How much does web scalability matter?**
Push-based integration is the more web-scalable of the two. If that is your main concern and webhooks are available, push is the stronger candidate.

**3. Can you expose a public endpoint?**
Push needs one, since the ticket system has to deliver its webhook events somewhere it can reach. A team that cannot provide a public endpoint cannot meet this requirement.

**4. How much does implementation effort matter?**
Pull-based integration is easier to implement than the webhook approach, which favors it when simplicity ranks highest.

**5. Can you find a workable pull frequency?**
The schedule is the weak point of pull. Fetching too often might send unnecessary calls to the support ticket system. Fetching too rarely might make routing overly slow. Consider how long a ticket can reasonably wait before you commit to this approach.